In Claude Managed Agents (beta), an environment of `type: "self_hosted"` takes a minimal configuration. Its `config` is the bare object shown here, with no other fields:

```json
{"type": "self_hosted"}
```

The `networking` and `packages` settings do not apply to this environment type. Environments are created with `POST /v1/environments`, and the request needs the `anthropic-beta: managed-agents-2026-04-01` header.